**50 people and 30 days: the numbers for sharing a Claude artifact by email**

Fifty is the maximum number of people from outside your organization you can invite to one Claude artifact, and that total includes invitations still waiting as well as those already accepted. Thirty days is how long a recipient has before an unaccepted invitation lapses; after acceptance there is no expiry. Recipients get the message in English. These values govern the email invitation feature for artifacts, which Pro, Max, Ultra, Team, and Enterprise plans have in beta.